Getting frames or samples out of a Zoom meeting in an Electron app takes four steps in a set order. Joining the meeting comes before anything else, since the raw data module is enabled only after meeting join; that is step one. Step two is subscribing to the streams that are relevant. In step three the frames or samples move over a controlled IPC/data path, IPC meaning inter-process communication. Step four adds backpressure, buffering and clean shutdown handling. The partner-built Zoom plugin for Claude documents this sequence as the Raw Data Pattern in its Electron Meeting SDK examples.